**`status: error` versus `grade: 0`**

`status: error` marks a case in an eval of a Claude-powered app where the API call itself failed. `grade: 0` is a score, and the runner (the script that executes the app on each input) should not write it for an API error. To verify this before the full run, cause an API error on purpose and read the result row that the runner writes. That row should carry `status: error`.